**`organization().connectors()` (Anthropic Rust SDK, beta)**

`client.beta().organization().connectors()` reads an organization's connectors in the Anthropic Rust SDK. The beta resource has only two methods of its own, and both are `GET` calls. `retrieve(ConnectorRetrieveParams)` sends `GET /v1/organizations/connectors/{connector_id}` and returns one `BetaConnector`. `list(ConnectorListParams)` sends `GET /v1/organizations/connectors` and returns `Page<BetaConnector>`. It offers no create, update or delete method.

```rust
// params: ConnectorRetrieveParams; returns BetaConnector
client.beta().organization().connectors().retrieve(params).await
```